**Sending HTTP headers with a Claude Code plugin archive download**

If the server hosting a plugin's archive expects particular HTTP headers, Claude Code v2.1.238 or later can send them when it downloads that archive. The maintainer puts them in the plugin's entry in `marketplace.json`, in an object named `headers`. On a name collision with the `headers` of the marketplace source (the object that tells Claude Code where to fetch the marketplace file), the entry's header is the one used.

```json
"headers": { "X-Channel": "stable" }
```